The Workday Developer Agent plugin for Claude Code keeps the agent's work visible in the developer's IDE, which is VS Code or Cursor. Workday Developer Agent, the agent Workday built for developing Extend apps, runs in the Developer Agent panel. There the developer sees the live session and approves or rejects every gated edit, meaning an edit held for the developer's decision. Claude then summarizes what changed.